**Q: If I add a custom connector for our whole Team plan, does everyone suddenly see everything I can see in that tool?**

Usually not. After a custom connector (a link from Claude to a remote MCP server) is added to a Team or Enterprise organization, each user connects to it and enables it individually. Claude can then access only the tools and data that the particular user has access to.

The exception is a connector that uses a shared credential, such as an API key. In that case everyone who uses the connector gets that credential's access, whatever their own permissions in the tool are. If you set the connector up with an API key that has broad access, every user of the connector receives that same broad access through Claude.